**Finishing an approval that left the block in place**

Approving a Connector Request through the Admin API happens in steps that each take effect on their own, so a call can enable the directory connector and approve the waiting members yet fail to remove the Connector Request Block (the setting that stops members from asking). To complete the job, send the approval again or delete the block directly. `POST /v1/organizations/connector_requests/{directory_connector_id}/approve` marks this outcome with HTTP 503 and error code `block_not_removed`. The beta Connectors API serves Claude Enterprise organizations, excluding those with HIPAA readiness enabled, and does not serve Claude Console organizations.